**Making links in user messages fetchable or not**

Whether the Claude API web fetch tool may fetch a URL because it appears in a user message is an all-or-nothing choice in the beta Messages endpoint. With `{"type": "all"}`, all user input contributes fetchable URLs, and with `{"type": "none"}`, no user input does. No `only` or `except` filter exists for this choice. The setting goes in the `user_input` key of the tool's `url_sources` parameter.

```json
"url_sources": {"user_input": {"type": "all"}}
```